**Async tools inside parallel tool use**

Async tools and parallel tool use work together in the Claude Messages API. An async tool is answered first with a running result, does its slow work in the background, and delivers its final output as a late result. Parallel tool use means that Claude calls several tools in one response, and some of those tools can be async. Two limits apply: the model must be one that supports async tools, and the SDK's tool runner doesn't support them, so the application's own loop calls the API directly.